**Q: Admin here. Where's the switch to enable Claude in Chrome for Claude Desktop on third-party (3P)?**

A: It's on claude.ai. Go to **Organization settings**, open the **Claude in Chrome** page, and turn on the **Enable for your team** switch. Claude in Chrome is Anthropic's browser extension that lets Claude work in a user's own Google Chrome or Microsoft Edge during tasks and Code sessions.

Two conditions apply. On 3P, the extension is available only to organizations managed from the Enterprise Admin Console. Also, if any device runs a version before Claude Desktop 20.24353.0, keep **Allow local MCP servers** on, on the **Connectors** page under **Desktop 3P**, because those versions don't connect to Claude in Chrome while that switch is off.